**Splitting a web setup across two Console screens**

Say an agent needs results localized to the US, fetched pages capped in size, and one host blocked, all configured in the Claude Console. For Claude Managed Agents (beta header `managed-agents-2026-04-01`) the work divides in two. Localization (`user_location`) and the size cap (`max_content_tokens`) are written in the Raw view of the agent's configuration. Blocking the host, like any allowed or blocked domain, is done on the agent form, from the `web_search` or `web_fetch` row of the Built-in tools card.